Chunking is the preprocessing step in Retrieval Augmented Generation (RAG) that breaks a document into smaller pieces, so a Claude API application can send Claude only the relevant ones. There are many ways to chunk text. One option splits documents into equal-sized portions, and another creates chunks based on document structure, such as headers and sections. Each approach has trade-offs that need to be evaluated for the specific use case.